**Sending an organization's Claude Code traffic through a gateway**

When every developer's Claude Code requests should reach the model provider by way of a gateway the organization runs, four jobs fall to an administrator: setting the gateway up to pass along what Claude Code sends, handing out developer credentials, delivering the configuration via managed settings, and checking that it all works. Together these jobs make up an LLM gateway rollout. Installing and running the gateway product is not among them, since the rollout assumes a deployed product and the vendor's own documentation covers that part.